**GitHub gives me numeric IDs, so I pass them as Python ints, right?**

*I'm filling in `repository_id` and `repository_owner_id` for a workload identity federation rule with Anthropic's Admin API.*

No, quote them. Every claim value inside a rule's `match` is a string, including the ones that look like numbers. You can fetch both IDs with the GitHub CLI, which prints the repository ID and then the owner ID:

```
gh api repos/OWNER/REPO --jq '.id, .owner.id'
```

Paste each result between quotes in the `claims` passed to `client.beta.organization.federation.rules.create`:

```python
"claims": {"repository_id": "<repo-id>", "repository_owner_id": "<owner-id>",
           "ref": "refs/heads/main", "event_name": "push"}
```

That call needs an `org:admin` OAuth token.